**OpenSSL said `OK`, yet our Owner says my fingerprint isn't the new entry under Certificates. Can we at least clear out the old entry?**

Leave every entry as it is. In a Claude Enterprise MCP tunnel, switching to a certificate authority (CA) that setup added includes a comparison: you print the install's CA fingerprint, and an Owner checks it against the added CA. A passing `openssl verify` doesn't replace that step.

When the two differ, nothing gets revoked, and you change to a different repair: replacing the CA that setup created. Revoking a CA that an install still uses makes its requests fail immediately. For a research preview tunnel, these steps apply on release 3.0.0 or later.